The beta header `context-management-2025-06-27` turns on context editing in Claude API requests. Context editing is in beta and supports tool result clearing and thinking block clearing. In the Python SDK, the header value goes in the `betas` list:

```python
response = client.beta.messages.create(
    model="claude-opus-5-6",
    max_tokens=4096,
    messages=[{"role": "user", "content": "Search for recent developments in AI"}],
    tools=[{"type": "web_search_20250305", "name": "web_search"}],
    betas=["context-management-2025-06-27"],
    context_management={"edits": [{"type": "clear_tool_uses_20250919"}]},
)
```